# Three places where an orchestration harness distrusts model output

An agent harness receives model output in several roles: as tool arguments, as commands to execute and as findings to report. Anthropic's Python orchestration-mode example for the Claude API, where a main agent delegates subtasks to parallel subagents through a `Workflow` tool, applies a different safeguard to each.

**Shape of arguments: repair it.** The `subtasks` input may not arrive as a tidy array, so `normalize_subtasks` accepts alternatives:

| Input | Outcome |
|---|---|
| `["a", "b"]` | two subtasks |
| the string `'["a", "b"]'` | decoded as JSON, two subtasks |
| `"a\nb"` | split into lines, two subtasks |
| `"audit the parser"` | one subtask |
| `["a", 7, "  "]` | one subtask; non-string and blank items are dropped |
| `{"task": "a"}` | `[]`, because it is not a list |

**Completeness of calls: refuse it.** When a response stops at `max_tokens`, the main loop runs none of its tool calls, neither `Workflow` nor `bash`. The check `case _ if response.stop_reason == "max_tokens"` precedes the per-tool cases. Every skipped call is still answered with a `tool_result` that has `is_error` true and reads "cut off at max_tokens, so not run".

**Truth of findings: attack it.** Each subagent result goes to a verifier subagent told to try to REFUTE it. The verifier must re-derive the claims with bash instead of trusting them, search for contradicting evidence and default to refuted if uncertain. It finishes with a `report_findings` call whose summary is `refuted: <why>` or `confirmed: <why>`, citing the file:line or command output that settled the question.

These checks do not contain commands. Bash in this example runs on the local machine without a sandbox, for verifiers too.